# Troubleshooting: MCP App entry points or embedded websites are missing in Claude

**Symptom.** Your MCP App, the interactive UI that your MCP server renders in a Claude conversation, has an entry point or an embedded website, and some people don't get it.

An entry point lets someone open the app from Claude's **Artifacts** page with no request to Claude, and pin it to the sidebar. An embedded website is your own site, such as your product's dashboard or editor, loaded in an `<iframe>` within the app.

**Check 1: the directory listing.** For a directory connector, both features are available only under a Verified listing. Anyone who installs the connector from a Community listing gets neither. A successful test with a custom connector doesn't change this, so the features can work on your test setup and still be absent for Community installs.

**Check 2: the server type.** Both features require a connector backed by a remote server. A local server doesn't meet that condition.

**Check 3: organization access.** Entry points aren't available in every organization, and neither are embedded websites in custom connectors. The side panel and app tools share this limit. Each capability has its own page with steps for checking whether your organization has access, and the check belongs before you build on the capability.

**Check 4: where you test.** Run your tests in the unified Claude experience, which combines chat and Cowork. Seeing that experience isn't evidence of access, because an organization can have it without having these capabilities. If you are in the unified experience and the feature is missing, go back to check 3.